The `fallback-credit-2026-07-01` beta determines whether a refusal from Claude comes with a fallback credit token, the token that lets a retry on another model pay cache read prices instead of cache write prices. A refusal has the token only when the request that was refused had the beta. On Claude Platform, send the beta on every request that might be refused, not just on the retry.